When help articles and the Fin AI support bot do not solve a Claude problem, the next step is a human specialist on Anthropic's Product Support team. Whether a person can reach that team depends on plan and role. Subscribers on the Pro or Max plan qualify, as do Team plan owners, Enterprise plan owners and Admins of the Claude Console. These users have full support access, which covers the documentation, Fin and the human team together.